A legal operations manager is setting up automated tracking of state regulators for her department. She notices that some states appear on her list of options while others are missing, and that several agencies have no feed to subscribe to at all.

The source catalog for the reg-feed-watcher skill, part of the regulatory-legal plugin in Anthropic's claude-for-legal repository, accounts for both gaps. It says plainly that its coverage of US state regulators is uneven, and that it prioritizes states with active privacy or consumer protection enforcement.

The missing feeds have a different cause: many state regulators publish HTML-only pages, which need scraping or change detection, unlike RSS, a semi-structured feed format. When a state source has no RSS, the catalog gives her two options. She can configure that source as "manual", or she can set up web-page change detection on it.